While tracing a login in the browser's network panel, a developer at a podcast-hosting company spots `iss` in the redirect that follows sign-in. It carries the identity provider's internal name. The team is about to publish split metadata for an episode-analytics MCP server, meaning OAuth documents edited so that Claude Enterprise calls the authorization server through an MCP tunnel.

That parameter, defined in RFC 9207, decides whether the plan works. Split metadata changes `issuer` to the route's tunnel hostname, such as `https://auth.abc123.tunnel.anthropic.com`. Any `iss` value in the redirect must match the new `issuer` exactly, or Claude refuses the sign-in.

The developer has to make the redirect carry the new value. An authorization server that adds its own issuer to the redirect, as Keycloak does, calls for the other method, **Tunnel OAuth configuration**, which keeps the URLs in a connector setting and leaves the documents unedited.